A beta header is how a developer on Claude Platform gets access to an experimental feature or a new model capability before it becomes part of the standard API. Dynamic workflows is one feature that depends on such a header. It belongs to Claude Managed Agents and lets an agent write programs that run many agents and combine what they return. The header it requires is `managed-agents-2026-04-01`.